**Q: Which Claude plan does an RIA need for the financial advisors plugin?**

The Claude for Financial Advisors plugin works on paid Claude plans. For a Registered Investment Advisor (RIA), though, Anthropic recommends the Enterprise plan. Its stated reason is that Enterprise is the only plan that includes audit logs and compliance controls for a regulated firm. The plugin will run on other paid plans, but those plans lack the audit logs and compliance controls that lead Anthropic to steer RIAs toward Enterprise.